For a pull request review that repeats every night, a Claude API deployment combines a time, a memory store and an opening instruction. The time is a cron expression with a timezone, and the store is referenced by its file path:

```yaml
schedule: {type: cron, expression: "0 3 * * *", timezone: America/Los_Angeles}
resources: [{path: ../memory_stores/review-notes.yaml, access: read_write}]
```

These keys go in the frontmatter, and the text below it, "Review any open pull requests. Start with the oldest.", begins every session. Save the file as `deployments/nightly.md` for `ant apply` (`ant` CLI 1.30.0 or later).